Copying rows from a spreadsheet into a web form one at a time is slow. With a file like `contacts.csv` on disk and a CRM in the browser, you can ask Claude to click "Add Contact" for every row and complete the name, email and phone fields. Claude pulls the values from the local file, moves through the site, and types in each record. This form-filling automation is part of Claude Code's integration with the Claude in Chrome extension.